To have Claude Code work on two or more tasks at once in Claude Desktop, you keep each task in a separate conversation, and each conversation retains a chat history of its own. The Code tab calls these conversations sessions, and its sidebar is where they are listed and run side by side in parallel. Your local computer, the cloud, and an SSH connection are all places where a session can run.